When Claude Desktop on 3P (third-party) with Microsoft Foundry is going out broadly and each person needs their own identity, a shared API key does not meet the need. Each user should instead authenticate with their own Entra ID account from within the app. A device code, the system browser and the OS identity broker are the three ways to do that. Administrators set this up with `inferenceFoundryTenantId`, `inferenceFoundryClientId` and `inferenceFoundryAuthFlow`, and the approach is called in-app Entra ID sign-in.